`git` is one of the marketplace source types in Claude Code's `extraKnownMarketplaces` setting, which registers plugin marketplaces by name. It points to a git repository through a `url` field and works with any git hosting service, self-hosted GitLab and Bitbucket included.

```json
{
  "extraKnownMarketplaces": {
    "security-plugins": {
      "source": {
        "source": "git",
        "url": "https://git.example.com/security/plugins.git"
      }
    }
  }
}
```